Denying reads of the whole filesystem root and then allowing the root again leaves everything as readable as before. The reason is mechanical: a deny on `/` is turned into denies on each child of the root, all of which fall under the allow on `/`. So `denyRead: ["/"]` with `allowRead: ["/"]` has no blocking effect in the Linux implementation of Anthropic Sandbox Runtime (srt).